**Pre-launch checklist: tools on a Claude Managed Agents self-hosted worker**

Run through these items before sending real sessions to a self-hosted sandbox. Claude Managed Agents is in beta (header `managed-agents-2026-04-01`). The worker is your process that claims and runs a session's work. The timing items cover the Python, TypeScript and Go SDKs.

1. **Every custom tool has something serving it.** List the custom tools the agent can call and write next to each one the worker or client that serves it. A tool with a blank beside it will never return a result, and the session will sit `idle` with `requires_action` as its stop reason.

2. **Every MCP client has a timeout.** If you wrap an MCP server, set a timeout on the MCP client that calls it. Otherwise a hung call turns into an error tool result only when a backstop, a fallback limit, fires.

3. **The team knows its own backstop.** Python and Go workers both wait for the worker's tool call limit, which fires after 325 seconds. On a TypeScript worker, the MCP SDK's default request timeout ends the hung call after about a minute. These figures describe clients that have no timeout.

4. **The runbook starts with session state.** For a report that a custom tool call never returned, the first step is to see whether the session is `idle` with a `requires_action` stop reason. If so, the runbook sends the reader to two checks: whether the call needs your tool confirmation, and whether the tool has a worker or client serving it, using the list from item 1.